**Stale `thinking` blocks under preserved thinking**

A stale `thinking` block is one whose `signature` no longer matches the conversation sent with it. On Claude models with preserved thinking, such as Claude Fable 5.2, Opus 5.5 and Claude Haiku 5.5, the `signature` records every message before the block, so one edit to an earlier turn invalidates every thinking block after that turn. The failure also repeats: the same stale block fails the Claude API's check again on every later request that replays it.